Filtering logs to the last ten minutes showed a developer at a solar installer nothing except `relay authenticated`, over and over. The tunnel client, part of the company's Claude Enterprise MCP tunnel stack, had been up for an hour without connecting.

A tunnel client that is refused because the tunnel is at its limit waits and repeats exactly that line. The confirmation is a different line, `relay reports this tunnel at capacity`, and it appears only in about the first minute of the wait. A `--since` filter can hide it, so the developer reads the tunnel client's log without `--since`. The client's `doctor` command doesn't settle the question, because its checks pass when the tunnel is at capacity.

On Helm, an older capacity line from a pod that shows `2/2` under `READY` needs no action.